# Questions from a team building a reading assistant on the Claude API

A reading assistant built with the Python SDK and `claude-opus-5-6` can pull in webpages and PDFs through web fetch, a server tool that the API runs during the request. Teams adding it tend to ask the same things.

**What is the smallest request that works?**

List the tool in `tools` when calling `client.messages.create`:

```python
import anthropic

client = anthropic.Anthropic()

response = client.messages.create(
    model="claude-opus-5-6",
    max_tokens=4096,
    messages=[
        {
            "role": "user",
            "content": "Please analyze the content at https://example.com/article",
        }
    ],
    tools=[{"type": "web_fetch_20250910", "name": "web_fetch", "max_uses": 5}],
)
print(response)
```

Here `web_fetch_20250910` is the basic version, and the optional `max_uses` value caps the turn at five fetches.

**Will the model fetch something on every message?**

No. `claude-opus-5-6` fetches when the request points at a specific page or document. A URL in the conversation qualifies, and so does one that arrived in a previous tool result. "Summarize this article: `<url>`" is the typical trigger.

**A user asked "What are best practices for REST API design?" and nothing was fetched. Is that a bug?**

It is expected. General-knowledge and open-ended questions that reference no particular page are answered directly, even with the tool in the request.

**What if someone writes "check that library's README" and pastes no link?**

A named resource, such as a particular article, README, pricing page or documentation section, can still be fetched, on one condition: the web search tool must also be enabled. The model locates the resource through search first and then fetches it.